Adding commerce, previewing and deploying are three tasks that Claude users can handle in a WordPress project through skills for WooCommerce and Jetpack. Those two sets of skills are included in Build with WordPress, a plugin listed in the Claude plugin marketplace whose stated range runs from themes and plugins to commerce and deployment.